A lab deciding whether to link its BioRender accounts to Claude does not need to budget for an extra license or a setup charge, because neither is required for access. The cost-related point to track comes after setup, since each drafted figure counts toward the user's BioRender AI usage while searches stay free on every BioRender plan. These terms apply to the BioRender connector for Claude, which is available to active BioRender account holders.